The token audience for an authorization server connected in Claude Tag federated agent access comes from one of two values. If you entered the server's issuer identifier, the audience is that identifier as you typed it; it must be an HTTPS URL on the same host as the token endpoint and follow the same address rules. If you left the issuer identifier empty, the audience is exactly the token endpoint URL. Once the server is connected, the audience can't be changed.